**Recognizing a model that Mantle doesn't serve**

Claude Code can be pointed at a model that isn't part of the lineup on Mantle, the Amazon Bedrock endpoint associated with `CLAUDE_CODE_USE_MANTLE`. The request then fails because Mantle doesn't serve that model. You can tell this failure apart from permission and account access problems, which come back as a `403`, by its status code and wording: it is a `400`, and the message names the model ID.